`model_breakdown` splits a Claude Code Analytics API record's token and cost data by Claude model, with one array entry for each model used. Every entry has a `model` identifier, a `tokens` object holding `input`, `output`, `cache_read` and `cache_creation` counts, and an `estimated_cost` object whose `amount` is in US cents. This entry describes usage of `claude-opus-5-6`:

```json
{
  "model": "claude-opus-5-6",
  "tokens": {
    "input": 100000,
    "output": 35000,
    "cache_read": 10000,
    "cache_creation": 5000
  },
  "estimated_cost": { "currency": "USD", "amount": 113 }
}
```